Teams, tools and processes are recorded in `memory/context/company.md`, while the complete list of acronyms, terms, nicknames and codenames, called the "full decoder ring," goes into `memory/glossary.md`. Individual profiles use the pattern `memory/people/{name}.md`, and project details use `memory/projects/{name}.md`. Together these files form the deep memory directory, `memory/`, that Claude sets up when following the `start` skill in Anthropic's productivity plugin.